On Kubernetes, a self-hosted Claude Managed Agents server receives the key for signing agent identity tokens through a generic secret in the `cma-server` namespace. The secret is built from the key file by running `kubectl -n cma-server create secret generic cma-agent-identity --from-file=agent-identity/signing-key.pem`. The server chart then has to be told the secret's name, `cma-agent-identity`, and the entry for that in its values file is `server.agentIdentity.secretName`.